**Q: My session list page crawls once there are lots of sessions, because my custom `SessionStore` ends up loading every transcript. Does the Python Agent SDK offer a cheaper way to list them?**

Yes. Version 0.1.65 of the Claude Agent SDK for Python added an optional protocol method, `SessionStore.list_session_summaries()`, and a helper, `fold_session_summary()`, for O(1)-per-session list views.

The gain depends on your store maintaining append-time summary sidecars, meaning summaries kept alongside the transcripts and maintained as entries are appended. A store that does so can serve `list_sessions_from_store()` without loading full transcripts, which reduced round-trips from N to 1 for N sessions. The method is optional in the protocol, so your adapter has to implement it to benefit.